**I'm fairly new to Docker Compose. While restoring a backup of self-hosted Claude Managed Agents, how do I start the server without everything else coming up?**

Name the server's service at the end of the command, and Compose starts only that service of the old release, the one that the backup came from:

```bash
docker compose up --build -d cma-server
```

Stacks that use `docker-compose.scale.yml` also need the load balancer, so add `lb` to the end:

```bash
docker compose up --build -d cma-server lb
```

Keeping the sandboxes stopped gives you time to correct the restored records first. One version condition applies: if the old release is earlier than 0.16.0, use its earlier service and command names.